Structured log ingestion calls for JSON output, but the `ant` CLI worker for self-hosted Claude Managed Agents (beta) writes its logs in `text` format by default. To switch, start the worker with the value `json` on the `--log-format` flag. The example applies it to `ant beta:worker run`, the command that handles one claimed session and exits:

```bash
ant beta:worker run --log-format json
```